**Lecture excerpt: following data through a Claude Managed Agents session**

Let us take one Claude Managed Agents session and ask, for each kind of activity, which data residency control places it.

Start with model requests. Their location is the inference geo, meaning the geography where model inference runs. In Managed Agents you pin it on the agent: `inference_geo` in the agent's model configuration fixes the geography that serves model requests for sessions running that agent. The parameter is supported on Claude 4.6 and later models. A session may override the pin when it is created. An agent with no pin follows the workspace's default inference geo, request by request.

A student asked last week whether pinning `"us"` also settles where data is kept. It does not. Claude Platform has two independent settings, and `inference_geo` reaches only model inference. The other is workspace geo, which belongs to the workspace as a whole and is configured in the Claude Console. It decides where data is stored at rest, and it also decides where endpoint processing happens. Image transcoding and code execution are examples of endpoint processing, so questions about their location go to workspace geo.

Now add a self-hosted sandbox. Tool execution and the sandbox filesystem then stay on infrastructure that you control. Notice what remains outside that boundary. If the session has memory stores attached, Anthropic still stores their contents, and copies them to your sandbox for the session.

For next time, draw up three columns labeled inference geo, workspace geo and self-hosted sandbox, and sort these items: a model request, data at rest, a file written by a tool in the sandbox. Then explain why memory store contents do not fit the third column alone.